**Forum answer: "Claude Fable 5.1 asked for three files at once, and one doesn't exist"**

> My Python agent got three `tool_use` blocks in a single response from Claude Fable 5.1. One path is missing. What do I send back? I'm not using any beta headers.

Send three `tool_result` blocks in one user message. Each is tied to its call by `"tool_use_id": block.id`. The missing file still gets a result: put an error text in `content` and flag it.

```python
tool_results.append(
    {
        "type": "tool_result",
        "tool_use_id": block.id,
        "content": f"File not found: {path}",
        "is_error": True,
    }
)
```

Three calls in one response is the pattern you want. When Claude Fable 5.1 makes one call per turn instead, answer quality does not suffer, but every added turn uses tokens, a round trip and wall-clock time.

If your loop falls into that slower pattern, you can nudge the model without a beta. Turn-scoped system messages would need the `mid-conversation-system-clear-at-2026-08-21` header, so in your setup add a text block to the user message that carries the results, placed after all the `tool_result` blocks. Its text is: "First privately list what you need next; then request every item that doesn't depend on another's result in this one response."

When the model stops calling tools and your loop exits, read the reply from the last response's first text block:

```python
next((block.text for block in response.content if block.type == "text"), "")
```

The `""` is the fallback value, returned if that response contains no text block.